Amazon Bedrock's streamlined deployment and monitoring capabilities have accelerated Brex's development process, according to Brex software engineer Jin Shao, quoted in Anthropic's case study on the company. Shao said the team can rapidly test new Claude models as they are released and scale its implementation without managing separate infrastructure, leaving it free to focus on building experiences for customers.